**Is writing tests first with Claude Code worth the extra time?**

*I've shipped software for years, and tests-first with an AI tool sounds like overhead when I could just ask for the feature.*

It does take more effort up front, but the test-driven development workflow dramatically increases Claude's effectiveness in Claude Code. In that workflow you share the relevant files, have Claude think of test cases without writing code, have it implement the tests you select, and then have it write code and iterate until those tests pass. What you get for the added work is code that is more likely to be robust and to handle edge cases you might not have considered at the start.